**GPU support in Claude Science: yes or no?**

It depends on where the code runs. Anthropic's cloud, the default location for Claude Science code, has no GPUs. The two options that use your own hardware do support them:

- **Your own computer:** NVIDIA GPUs and Apple silicon GPUs both work, and both need extra setup.
- **A server, lab machine, or cluster:** NVIDIA GPUs work, and Apple silicon GPUs work with extra setup.

A GPU job therefore has to leave the default cloud. You can move it to your own computer or to a connected machine with one of those GPUs. If you want cloud GPUs instead, the Claude Directory has a Modal plugin, with usage billed to your Modal workspace. On Team and Enterprise plans, an Owner adds that plugin first.